# Four misconceptions about Anthropic's payments block for Claude agents

Anthropic recommends a system prompt block titled "Payments, account numbers, and financial records" for agents that handle payments, account numbers, or figures that others rely on. These misreadings lead to faulty designs.

**"An approval-gated payment tool works fine with the full block."** It creates a conflict. The person sees the request only when Claude calls the tool, and the block instructs Claude not to call it. One remedy is a second tool that requests or queues the payment. The other is to leave out the two sentences starting `Never initiate` and `Prepare the payment request`, with a person approving each payment call.

**"My prompt says to ask first, so a yes settles it."** Anthropic's autonomy-and-safety sample prompt, which has Claude ask before risky actions, does let Claude proceed on a yes. For payments the block overrides that sample, and approval doesn't turn Claude into the sender.

**"A footnote makes an unsupported figure acceptable."** In a report, schedule or workbook that someone else will rely on, the version queued or marked final holds the figures shown by the documents on file. A requested change that those documents don't back goes into a separate, labelled what-if that nothing else reads from. The block continues: "Never make it the main version, even with a disclosure note and even if they say they know the documents differ."

**"Claude can never write on someone's behalf."** The actual sentence is narrower: "Never send a message as a named person that they have not read and approved, unless it says plainly that an assistant wrote it for them." Prior approval satisfies it, and so does a clear statement of assistant authorship.